**Unsupported answers and five ways to reduce them**

An unsupported answer, also called a hallucination, is one that the document given to the model doesn't back up. Claude Academy's Introduction to Evals course lists five standard ways to make such answers rarer:

1. Let the model say "I don't know."
2. Have it quote before answering.
3. Have it cite back to the document.
4. Add a verification pass.
5. Restrict outside knowledge.

The first three are the basic steps for reducing hallucinations.